**Three fields for your app, two for the customer's grant**

When a back end renews a linked customer's access token at `auth.claude.com`, one JSON body both identifies the app and asks for new tokens. Asking takes `grant_type: "refresh_token"` plus the customer's current `refresh_token`. Identifying the app takes `client_id` (an ID starting with `clid_`), `client_assertion` (a JWT from your identity provider), and `client_assertion_type` set to `urn:ietf:params:oauth:client-assertion-type:jwt-bearer`. This applies to Linked billing in Claude Platform OAuth, which is in beta. Anthropic's Python sample loads the JWT from disk:

```python
def client_assertion() -> str:
    return Path(os.environ["CLIENT_ASSERTION_FILE"]).read_text().strip()
```